**We want people to log in to Claude Desktop on 3P with their Google accounts. I made the OAuth client, but I can't find the credentials file box, and I'm unsure what to put for scopes. Help?**

The credentials file path field is hidden on purpose for in-app Google sign-in, so you can ignore it. With the **Vertex AI** provider (Google Cloud's Agent Platform), set **Credential kind** to **Interactive sign-in** and enter the **GCP project ID**, the **GCP region** (for example `us-east5`), and the two values from your OAuth client. The **Google OAuth client ID** looks like `1234567890-abc123.apps.googleusercontent.com`, and the **Google OAuth client secret** looks like `GOCSPX-xxxxxxxxxxxxxxxxxxxx`. Leave **Google OAuth scopes** empty to get the default. **Vertex AI base URL** is optional. In versions before Claude Desktop 19.28495.1, these OAuth field names begin with **Vertex OAuth**.